**Q: How close is Claude Platform on AWS to the direct Claude API for browser automation models? Just the differences, please.**

The only gap is the Mythos family. For the beta browser and computer use SDK toolsets, the Python and TypeScript classes that let Claude work in a browser or on a desktop, Claude Platform on AWS omits Claude Mythos 5.2, Claude Mythos 5.1 and Claude Mythos 5. Everything else on the Claude API's 14-model list carries over, which gives 11 models through the Messages API: Claude Fable 5.2, 5.1 and 5, Claude Opus 5.6, 5.5, 5 and 4.8, Claude Sonnet 5.6, 5.5 and 5, and Claude Haiku 5.5.